A veterinary clinic's software vendor runs three jobs with Claude: sorting appointment requests, drafting aftercare sheets and summarizing long case histories. Purchasing goes through AWS, and the lead developer needs to know which models she can choose from.

Claude Platform on AWS, the Anthropic-operated service accessed through an AWS account, offers four model families:

| Family | Versions | Model IDs |
| --- | --- | --- |
| Claude Fable | 5.2, 5.1, 5 | `claude-fable-5-2`, `claude-fable-5-1`, `claude-fable-5` |
| Claude Opus | 5.6, 5.5, 5, 4.8, 4.7, 4.6, 4.5 (deprecated) | `claude-opus-5-6`, `claude-opus-5-5`, `claude-opus-5`, `claude-opus-4-8`, `claude-opus-4-7`, `claude-opus-4-6`, `claude-opus-4-5` |
| Claude Sonnet | 5.6, 5.5, 5, 4.6 | `claude-sonnet-5-6`, `claude-sonnet-5-5`, `claude-sonnet-5`, `claude-sonnet-4-6` |
| Claude Haiku | 5.5, 4.5 | `claude-haiku-5-5`, `claude-haiku-4-5` |

She can assign any of these sixteen IDs to each job through the `model` field of a request. Claude Opus 4.5 is the only entry marked deprecated.